A genealogy-research helper is being wound down, and its developer hesitates to remove the AWS setup that lets Anthropic store data in the company's bucket. She fears that everything in it will vanish, so she has started scripting a full copy to a second bucket.

For a customer-held Amazon S3 bucket under Enterprise Frontier Safeguards (EFS), deleting the CloudFormation stack is how Anthropic's access ends, and it is not a wipe. The order matters: first read "Stop using your bucket" in Anthropic's documentation, then delete the stack.

Four things outlast the stack: the bucket, its bucket policy, its lifecycle rules and the KMS key that encrypts it. Retained data also stays until the owner deletes it. If she later wants that data gone, removing it is a separate job for her team.